Extra parameters, accepted values and response fields on the Claude API's Compliance Settings retrieval are beta features that a request opts into. The value that unlocks them is `efs-2026-10-01`, and it goes in the `anthropic-beta` header, which takes an array of AnthropicBeta values. That header can be left out, as can the string header `anthropic-version`. Both are optional on `GET /v1/organizations/compliance_settings`, the endpoint named Get Compliance Settings.